**Creating a dream in Go**

To make a new dream on the Anthropic API, a client posts to /v1/dreams. In anthropic-sdk-go, the request is described by an `anthropic.BetaDreamNewParams` struct, and the result comes back as a pointer to `anthropic.BetaDream` together with an error value. The beta method that performs this call is named `New`, and it sits on the `client.Beta.Dreams` service.

```go
client.Beta.Dreams.New(ctx context.Context, params anthropic.BetaDreamNewParams) (*anthropic.BetaDream, error)
```